**I uploaded a custom Skill to the Claude API for one of my app's users. It's private to that user's session, right?**

No, and that assumption is risky. A custom Agent Skill, meaning a bundle of instructions and scripts that you upload yourself, is available to the whole workspace it was uploaded to. Claude Platform does not tie it to an end user, a conversation or a session. Any API key that has access to the workspace can read the Skill, use it in requests, and also delete it, and that holds for every custom Skill stored there. If two sets of Skills must not be visible to each other, the workspace is the boundary to work with: upload them to different workspaces.